A build-tools maintainer wrote a start-up script that takes an exclusive lock before starting the program. It worked for a single command in testing, but she now plans to use it for Claude Code's background sessions and a colleague asks what happens if the script is called while its own lock is held.

That case will occur. Claude Code applies the launcher in `CLAUDE_CODE_PROCESS_WRAPPER` (v2.1.208 or later, ignored on Windows) to every nested self-spawn, meaning each time a Claude Code process starts another one from its own binary. A process that was already started through the launcher can therefore invoke the launcher again.

The launcher contract requires the script to tolerate being invoked from inside itself. If it acquires an exclusive resource, like her lock, it must detect that it already holds that resource.